Yuki, a data engineer, sees that Code Review left a few findings marked as optional on her pull request. Later the threads show as resolved, each with a reply from `claude[bot]`, yet her branch has no new commit. She assumed that a resolved thread meant changed code.

The replies came from PR Steward, the agent that works on GitHub pull requests you open in repositories where it's on. Its default for Code Review's optional findings is to reply and resolve the thread. It doesn't push for these findings alone, so a resolved thread of this kind can come with no code change.

If Yuki wants something different on this pull request, she can start a comment with `@claude` and say so. The default describes what PR Steward aims to do when it has no instructions from her.